After a nightly worker crashed halfway and restarted, the Claude usage dashboard at a telecom operator showed some events twice. The worker reads the Compliance API Activity Feed (`GET /v1/compliance/activities`), the record of an organization's administrative and resource events, and appends every row it receives.

Repeats are part of how the feed delivers. It should be treated as at-least-once. A traversal that paginates correctly gets each activity one or more times, and retrying after a partial failure can send activities that were stored on the earlier attempt. The remedy is to deduplicate on each activity's `id` field before writing:

```text
page = GET /v1/compliance/activities?before_id={cursor}&limit=5000
for activity in page.data:
  if activity.id not already stored:
    store(activity)
```

With that check in place, the worker can retry a failed run without inflating the dashboard. The key that it uses needs the `read:compliance_activities` scope.